**I'm drafting a vendor shortlist for tracing our Claude usage. How many partner options are there, and who are they?**

There are nineteen. Anthropic's partner platforms for OpenTelemetry traces from the Claude API and the Anthropic SDK are, in alphabetical order:

- Amazon CloudWatch Omni, Arize AI
- Braintrust
- Databricks, Datadog, Dynatrace
- Elastic
- Grafana Cloud
- Honeycomb
- Langfuse, LangSmith
- Mixpanel
- New Relic
- PostHog, Pydantic Logfire
- Raindrop
- Sentry, Snowflake, Splunk

Your shortlist can go beyond these names, because any platform that accepts the OpenTelemetry Protocol (OTLP) is a valid destination. A trace is the full record of one request through your system, and you can view it in the observability platform you already have.